**I assumed I'd send a PATCH or PUT to change an existing WIF federation rule. Is that how the Claude Admin API does it?**

The update method is `POST`. A single Workload Identity Federation (WIF) rule, the resource that binds an issuer to a service account, has one path for both reading and updating:

```
GET  https://api.anthropic.com/v1/organizations/federation_rules/{rule_id}
POST https://api.anthropic.com/v1/organizations/federation_rules/{rule_id}
```

`GET` reads the rule and `POST` updates it. Replace `{rule_id}` with the rule's `fdrl_...` ID. Both requests need the API version header and an OAuth bearer token that carries the `org:admin` scope. With OAuth authentication, you can only modify a rule whose `oauth_scope` is `workspace:developer` or `workspace:inference`. Rules with other scopes are changed in the Claude Console.